"Is this thing generally available, and do we need to look up which terms cover it?" The question appears as a comment on a design draft for a board-game rules assistant. The draft's author plans to fetch the cases that Anthropic sends for review and post them to the team's task board.

The plan relies on the Safety Cases API, the beta HTTP interface for listing, reading, and answering Safety Cases under Enterprise Frontier Safeguards. Enterprise Frontier Safeguards has not left beta, so the draft should label it that way.

On the second point, Enterprise Frontier Safeguards is available under the customer's agreement with Anthropic. Examples of such an agreement are the Internal use only terms, the Commercial Terms of Service (https://www.anthropic.com/legal/commercial-terms), and the Service Specific Terms (https://www.anthropic.com/legal/service-specific-terms). The author can reply with the beta status and point to the company's own agreement.